Seeing `Writing to /etc is not allowed` in the Write tool's result confirms that an `/etc` guard is firing in a Claude Agent SDK app. To produce it, attach the guard callback to the `PreToolUse` event using the matcher `Write|Edit`, prompt the agent to create a file somewhere under `/etc`, and read the message stream. The string comes from the callback's `permissionDecisionReason` field. A TypeScript setup looks like this:

```typescript
const blockEtcWrites: HookCallback = async (input, toolUseID, { signal }) => {
  const preInput = input as PreToolUseHookInput;
  const toolInput = preInput.tool_input as Record<string, unknown>;
  const filePath = toolInput?.file_path as string;
  if (filePath?.startsWith("/etc")) {
    return {
      hookSpecificOutput: {
        hookEventName: preInput.hook_event_name,
        permissionDecision: "deny",
        permissionDecisionReason: "Writing to /etc is not allowed"
      }
    };
  }
  return {};
};

const options = {
  hooks: { PreToolUse: [{ matcher: "Write|Edit", hooks: [blockEtcWrites] }] }
};
```